A university researcher reuses two small Python shortcuts across her notebooks, `add_user_message` and `add_assistant_message`. Each adds a dictionary with `"role"` and `"content"` to her conversation list, and both were written for a single piece of text. She is now letting Claude call functions and wonders whether the shortcuts still suffice.

Once tool use in Claude's Messages API is involved, helpers that support only single text blocks must be updated to handle multi-block content. An assistant message that uses a tool typically holds a text block and a tool use block, which tells her code which function to call. Her assistant helper has to store the whole structure, with the same effect as this:

```python
messages.append({
    "role": "assistant",
    "content": response.content
})
```

Both helpers need to accommodate these more complex content structures, because Claude doesn't store history and her list must hold every block.